**Claude Code is halfway through a job and I can see it heading the wrong way. Do I have to wait until it finishes?**

You don't have to wait. Claude Code works in an agentic loop, a repeating cycle of gathering context, taking action and verifying results, and you are part of that loop too. You can interrupt it at any point.

An interruption can serve three purposes. You can steer Claude in a different direction, you can give it additional context, or you can ask it to try a different approach. If Claude is editing the wrong module, for example, stop it and name the one you meant.